**Seeing what an imported MCP server will run before it is saved**

Variables like `NODE_OPTIONS` and `npm_config_registry` control the runtime, so they deserve attention when someone else wrote the launch configuration. The web client in version 2 of the MCP Inspector highlights them, lists the value of each environment variable alongside the precise command line, and saves nothing until you confirm. Packages containing unsafe tokens or an environment-variable name that is invalid are turned away outright. This is the review that every imported `server.json` launch goes through.